**Q: There's an expiry timestamp on my message batch. How far out is it set?**

It was 24 hours after creation in the example output of the Claude Cookbook's Message Batches API tutorial from October 8, 2024. That batch had a `created_at` of 2024-10-08 00:23:58 UTC and an `expires_at` of 2024-10-09 00:23:58 UTC. The value was already present while the batch was `'in_progress'` and was the same after it `'ended'`. To see your own batch's time, read the field with the Anthropic Python SDK's beta methods, where `batch_id` is the ID returned at creation:

```python
import anthropic

client = anthropic.Anthropic()
batch = client.beta.messages.batches.retrieve(batch_id)
print(f"Created: {batch.created_at}")
print(f"Expires: {batch.expires_at}")
```